Members who share the same prompt with Claude again and again spend tokens, the unit of Claude Enterprise consumption, on that repetition. A lighter approach is a customization that is loaded only at the moment a task needs it. That customization is a skill, and using one in place of the repeated prompt brings two gains: lower token use and greater consistency.